**Could someone sketch a minimal tool class for Claude in Java, with an enum parameter?**

In the Anthropic Java SDK, public fields are the parameters, an ordinary method holds the logic, and two Jackson annotations carry the descriptions:

```java
import com.fasterxml.jackson.annotation.JsonClassDescription;
import com.fasterxml.jackson.annotation.JsonPropertyDescription;

enum Unit { CELSIUS, FAHRENHEIT }

@JsonClassDescription("Get the weather in a given location")
static class GetWeather {

    @JsonPropertyDescription("The city and state, e.g. San Francisco, CA")
    public String location;

    @JsonPropertyDescription("The unit of temperature")
    public Unit unit;

    public Weather execute() {
        return new Weather(unit == Unit.CELSIUS ? "27C" : "80F");
    }
}
```

`@JsonClassDescription` describes the tool as a whole, and `@JsonPropertyDescription` describes a single parameter. `Weather` is your own result class, and `execute()` is a method your code calls when Claude requests the tool. Keep the class top-level or `static` nested, then register it with `.addTool(GetWeather.class)` on the beta `MessageCreateParams` builder.